Session content in Claude Managed Agents (beta), meaning conversation content and tool outputs, leaves Anthropic's data lifecycle controls at the moment it arrives at a self-hosted worker. From then on Anthropic has no visibility into what the worker does with it and no way to enforce data retention in your environment. Retaining, redacting, or deleting that data under your own policies is your responsibility as the operator of the self-hosted sandbox.